**Q: `claude-fable-5` declined with `output_tokens: 0` and `claude-opus-4-8` answered. How does that one call land on my limits?**

On both models. In the Claude API's server-side fallback beta, every attempt that runs counts against its own model's rate limits, and a declined attempt is included. `usage.iterations` lists the attempts (shortened here):

```json
"iterations": [
  { "type": "message", "model": "claude-fable-5", "input_tokens": 535, "output_tokens": 0 },
  { "type": "fallback_message", "model": "claude-opus-4-8", "input_tokens": 412, "output_tokens": 264 }
]
```

An attempt that a rate limit blocks is treated differently: it uses no tokens and counts as one request. A turn served by sticky routing, which skips the requested model on a conversation's later requests, counts only against the fallback model's limits.